**Could someone chatting with my public-facing bot talk the permission check into letting a call through?**

They could, if you pass their words along as `user.message` events. The `auto` permission policy in Claude Managed Agents (beta) treats the content of those events as your intent, and intent can lead the server to allow a call it would otherwise deny. Untrusted end-user input relayed there counts as your intent as well.

Go through the agent's tools and ask which ones you wouldn't let that end user run unreviewed, then set those to `always_ask` so each call waits for your approval. A `configs` entry on the toolset does it, shown here in Python:

```python
"configs": [{"name": "bash", "permission_policy": {"type": "always_ask"}}]
```